Before the quarterly board pack goes out, a financial planning manager at a software company wants two things from Claude: some analysis of the firm's treasury data and a look at where cash is heading. He checks which tools the Atlar connector for Claude offers for each job, since Atlar is the treasury platform his team runs on. For analysis, the connector provides three tools whose names begin with `analytics_`:

- `analytics_describe_dataset`
- `analytics_raw_data`
- `analytics_statistics`

For looking ahead, it provides two forecasting tools, `cashflow_forecast` and `forecast`. All five appear in the tool list on Atlar's page in the Claude marketplace, which describes the connector as a way for Claude to query live Atlar data, forecasts and cash flows included.